`sevt_abc123` is the kind of value that identifies a session event in Claude Managed Agents. When the agent calls one of your custom tools, the `agent.custom_tool_use` event has such an `id`, and your reply repeats it so that the output is tied to that call. The output goes into an array of content blocks. In the TypeScript SDK's beta sessions API, the reply object reads:

```typescript
{
  type: "user.custom_tool_result",
  custom_tool_use_id: "sevt_abc123",
  content: [{ type: "text", text: "All 42 tests passed." }],
}
```

The copied event ID belongs in `custom_tool_use_id`, and the block array belongs in `content`.